**Worked Example: Checking Medicare Coverage in Claude Before Prescribing Home Oxygen**

A physician in California is considering home oxygen therapy for a Medicare patient. She wants to confirm coverage and medical necessity requirements beforehand so that the claim is not denied. This is pre-service coverage verification, one of the uses of Claude's CMS Coverage connector.

**Step 1: Check the scope.** The connector reaches the Medicare Coverage Database of the Centers for Medicare & Medicaid Services (CMS) and handles Medicare Part B alone. Oxygen systems are durable medical equipment, which is in scope. Had her question concerned a Part D drug formulary or a Part A inpatient stay, the connector would not hold the answer.

**Step 2: Connect.** As an individual Claude user, she opens Settings > Connectors, locates "CMS Coverage" and clicks "Connect". In doing so she agrees to any third-party license agreements that govern the returned data.

**Step 3: Ask.**

> What are the medical necessity criteria for home oxygen therapy in California?

The connector gives Claude searchable access to National Coverage Determinations (NCDs, nationwide policies), Local Coverage Determinations (LCDs, regional policies), billing articles and policy updates.

**Step 4: Read a policy in full.** When a complete document is needed, detail retrieval tools such as `get_ncd`, `get_nca` and `get_cal` fetch it, including indications, limitations, coverage criteria, documentation requirements and effective dates.

**Step 5: Hand off.** The clinic's prior authorization specialist can use the same connector to research the coverage criteria and documentation standards that an authorization request has to meet.